The type checker flags a Python module in a music-school scheduling app after an SDK upgrade. The module annotates the small object that tells a chat request which instruction folder Claude should load, and the annotation no longer fits.

That object is a container Skill reference: an entry in the `container` parameter of a Messages request that points to an Agent Skill. In the beta Messages types of newer SDK releases, such as Python SDK 1.2.0 and later, its type was renamed from `BetaSkill` to `BetaContainerSkill`. The fields are still `type`, `skill_id` and `version`.

The old name remains in use with a new meaning. `BetaSkill` now names the Skill resource itself, so the pair matches `Skill` and `ContainerSkill` in the non-beta types. Changing the annotation to `BetaContainerSkill` is the fix.